Field technicians use an equipment-repair assistant that ships inside a larger industrial suite. It has no public page of its own, and its sign-in callbacks sit on several unrelated hostnames. The developer has started sketching a placeholder site just to satisfy a launch form, so that factories can connect and pay for their own Claude usage.

The placeholder is unnecessary when Anthropic invoices the developer's organization for API usage and the organization buys no prepaid credits. Under invoiced billing, a Linked billing app on Claude Platform publishes without a homepage and without a proven domain, and the rule for redirect URIs doesn't apply, so the callback hostnames can stay where they are. Client authentication must already be set up before the developer clicks **Publish app**.

Linked billing belongs to Claude Platform OAuth, a Beta Service whose endpoints, parameters and behavior can change during the beta.